A valid resource URI, the appropriate MIME type, and a payload of text or base64-encoded blob data are all mandatory (MUST) when a Model Context Protocol (MCP) server places a resource's contents inside a prompt message. Version 2026-07-28 accepts both textual and binary payloads, with binary data called a blob and encoded in base64. A plain text case looks like this:

```json
{"type": "resource", "resource": {"uri": "resource://example", "mimeType": "text/plain", "text": "Resource content"}}
```

These rules govern the content type known as an embedded resource.